**What remains after a Claude dream hits an error**

An error that stops a dream does not erase the work already written. In the Claude Dreams API (beta), a dream reorganizes a memory store using past sessions, and any memory store named in its `outputs` retains the content written up to the point where the job stopped. That content is not the complete result. To learn the cause, read the dream object's `error` field, which is `null` for every other status. A dream that ends this way has the final status `failed`.